**`mod.rs` under `src/platforms/`: setup reference for each cloud client (Rust)**

`src/platforms/<module>/mod.rs` in the `anthropic` crate shows how to set up the client for one cloud platform, where `<module>` is that platform's module name, such as `bedrock` or `bedrock_mantle`. After installation, the crate's source is found under `~/.cargo/registry/src/`. Every cloud platform that the Claude API Rust SDK supports has a Cargo feature and a client of its own in `anthropic::platforms`.